**Turning on Bash sandboxing with a value developers can't override**

An administrator who wants Claude Code's Bash sandboxing switched on, whatever a developer has chosen for that switch, puts the value in managed settings. When the organization's policy and a developer's own setting disagree, Claude Code follows the managed one. The key is `enabled` inside the `sandbox` object, written `sandbox.enabled`, and the policy sets it as `{"sandbox": {"enabled": true}}`.